Callum's farm-equipment rental portal calls Claude through Amazon Bedrock. Before letting a tool upgrade the model, he has two fears: that it will rewrite the model names into a format his cloud doesn't use, and that it will add features his platform doesn't offer.

`/claude-api migrate` covers both through cloud platform detection. It is the model-migration subcommand of the `claude-api` Agent Skill, which ships with Claude Code. Platform-specific model ID formats are preserved, so the `anthropic.` prefix used on Amazon Bedrock stays in place while the model is swapped. Changes for features that are unavailable on partner-operated platforms are skipped.

```text
/claude-api migrate this project to the latest Claude Opus model
```

After the edits, Callum works through the skill's closing checklist, which typically includes integration tests.